**Exchanging a signed JWT for an MCP Bearer token**

To obtain a Bearer token for Model Context Protocol (MCP) requests from a signed JWT, a client tells the authorization server the grant type, the assertion type, the assertion itself and the URI of the MCP server:

```
POST /token
grant_type=client_credentials
client_assertion_type=urn:ietf:params:oauth:client-assertion-type:jwt-bearer
client_assertion=<signed JWT>
resource=<MCP server URI>
```

The signed JWT goes in `client_assertion`, the MCP server URI goes in `resource`, and the token comes back as `access_token`. This exchange is the JWT Bearer Assertion format of MCP's OAuth Client Credentials extension.